Before trying a new paper search add-on for Claude, a physiotherapist has three practical questions. Does he have to create an account? What will it read? And how can he check a claim against the study itself?

The Claude marketplace listing for SciSpace answers all three. No sign-in is needed. The plugin is read-only, which the listing explains this way: "SciSpace searches its public index of papers and does not access your files or accounts." For checking, the listing says every result links back to the original paper so that the user can verify it.

In practice he adds SciSpace to Claude, asks for studies on his clinical question without logging in to SciSpace, and opens the link on any result to read what the authors wrote.